**Why `parse()` cannot stream in the Anthropic Python SDK**

A parse call in the Anthropic Python SDK is non-streaming every time; there is no switch that turns it into a stream. Earlier `0.x` versions suggested otherwise by exposing an option that led to a crash whenever it was enabled. That option was the `stream` argument, and version 1 removed it from `messages.parse()` and from `beta.messages.parse()`. Call `parse()` without it, or move to `client.messages.stream()` when events are needed as they arrive.

```python
client.messages.parse(..., output_format=Order)  # non-streaming request
```